A broken upstream source, a row count that is implausible, or a change in an upstream source's structure will each stop a data pipeline so that bad data is not published. These automated checks, called quality gates, stand in front of a daily refresh. The description comes from the Claude marketplace listing of Twinkle Hub, a service for government and parliamentary open data.